# Worked example: a Claude Tag thread after the channel is shared with another company

Priya has been working with Claude Tag, the Slack app mentioned as `@Claude`, in a thread in an internal project channel. Her team then shares that channel with a partner company through Slack Connect, Slack's way of sharing a channel between companies.

She returns to the thread and finds this notice: "This channel is now shared with another organization through Slack Connect, so this thread's earlier session can't continue here". It tells her that Claude's work in this thread began before the channel was shared. The step for this notice is to mention `@Claude` in a new thread, so she does.

Suppose that mention gets no answer and no notice. This matches the default, under which Claude is off in Slack Connect channels and posts nothing to explain the silence. Only an Owner or a Claude Tag admin can turn it on for these channels.

Priya now has two routes. She can move the conversation to a DM, or to an internal channel that belongs to a single workspace, and mention Claude there. She can also ask her admin, the person who manages the organization's Claude account at claude.ai, to turn Claude on for Slack Connect. She picks the DM for today's task and sends the request to her admin.

One outcome would have changed her plan. Had she seen a notice visible only to her that starts "Claude can't work with you in this conversation: it couldn't confirm", the right step would have been to ask her admin to check the causes of that notice instead.